Kwame is a junior developer at an auction house adding live video to a WPF bidding desk. He needs a small object that carries each new picture to the window along with a note of whose camera it came from.

The WPF version of the Zoom plugin's UI Integration Guide for Zoom Video SDK Windows defines an event arguments class for this:

```csharp
public class VideoFrameEventArgs : EventArgs {
    public BitmapSource Frame { get; set; }  // WPF type
    public string UserId { get; set; }
}
```

`VideoFrameEventArgs` derives from `EventArgs`. Its `Frame` property is a `BitmapSource` instead of a Bitmap, because `BitmapSource` is the video type WPF displays through `Image.Source`. The `UserId` string identifies the user; for the local preview, the guide passes `"self"`. Kwame's window handler can then assign `e.Frame` straight to an image control.